Get Queue Statistics is an endpoint in the Claude API's beta Environments API that returns statistics about an environment's work queue. It uses the GET method. The path identifies the environment through `environment_id` and ends in `work/stats`, and it contains no work item ID:

```
GET /v1/environments/{environment_id}/work/stats
```